The monthly bill at a travel-planning startup has two parts. One is an itinerary assistant built on Managed Agents. The other is a script that sends plain Messages API calls to summarize hotel reviews. A founder asks the developer to move everything to the half-price, wait-a-while option.

Only the review script can move. Batch processing, which handles many requests asynchronously at a 50 percent discount, is not available for Managed Agents, so the itinerary assistant stays as it is. The Message Batches API takes Messages requests, which makes the review summaries a good match. The developer gives each review request a unique `custom_id`, submits the set to `/v1/messages/batches`, polls the batch status, and retrieves results when processing has ended for all requests. Most batches finish in less than 1 hour, though some take up to 24 hours.